**Do I need to wrap every Claude call in my own tracing code?**

*Our team plans to write a small decorator around the Anthropic Java SDK client so that each Claude API call shows up in our distributed traces. Is that the usual approach?*

You can probably skip the decorator. The Anthropic Java SDK has OpenTelemetry tracing built in. A span is OpenTelemetry's record of one operation inside a trace, and the SDK produces one for every request that it sends. The condition is on your side: your application has to register an OpenTelemetry tracer provider. Once a provider is registered, the per-request spans come from the SDK itself. Getting those spans into your observability platform is a separate setup step, covered in Anthropic's guide "Set up OpenTelemetry with the Anthropic SDK."